Sampled QA on live output, regression evals for every change (model upgrades included), and alerts for drift and cost per case are how a production agent gets measured. Mistakes feed back too: a case that reviewers find the agent handled wrongly joins the golden dataset of real test cases, so later changes are checked against it. Measurement is one of two key duties that Anthropic's forward deployed engineers give a live agent's owners in their playbook. The other is keeping the agent aligned with the standard operating procedure (SOP).